**Are there ordering rules for tool answers in Managed Agents async sessions? I'd rather learn them now than from error logs.**

There is one. With async tools in Claude Managed Agents (beta), where the agent keeps working while its calls are open, a custom tool call that needs confirmation must get its `user.tool_confirmation` event before its `user.custom_tool_result` event. Send the result first and the request gets a 400 error. You can recognize such a call by an `agent.custom_tool_use` event whose `evaluated_permission` is `ask`.

Outside that case, answers can go in any order. If a lookup that was called second finishes before a build that was called first, send the lookup's result first. You also don't need an idle session, because answers can be sent while the status is `running`.